A security engineer at a logistics company is building an archive that collects what happened in employees' AI coding and desktop work sessions. Her team has a rule of its own: production pipelines may only call endpoints that have finished their beta period. For that reason the archive job has been sitting in a staging branch.

The endpoints she needs belong to the Compliance API on Claude Platform, whose session endpoints retrieve session transcripts. On August 26, 2026, those session endpoints left beta for two products: Cowork and Claude Code. Her job can move to production for sessions from either one.

The status is set per product. Transcripts of Claude Science sessions and Claude for Microsoft 365 sessions were added to the local session endpoints on the same date, but in beta, so her rule would still hold those back.